**What the claude-for-legal cookbooks include and leave out**

The managed-agent cookbooks in Anthropic's anthropics/claude-for-legal repository offer a working manifest structure, a reference architecture with security tiers, skills the repository describes as proven in the Claude Code plugins, and examples of steering events (messages that direct an agent's session). A production-ready agent is not included. Teams must wire the MCP connectors to their systems, set the cadence, configure notification routing, tune prompts for their practice and run their own evaluation before trusting output. Nor do the cookbooks replace a lawyer: the agents monitor, extract and draft, while a lawyer reviews, verifies and decides.